# What is left to do once the agents are quiet

A vineyard's harvest-planning tool runs on self-hosted Claude Managed Agents 0.15.0. Its developer has halted all running work for the move to 0.20.0 and wants to know the order of the remaining jobs.

Three stages follow, on Kubernetes and Docker Compose alike:

1. **Back up the database.** `pg_dump` output is encrypted with the `age` tool. Any error from this command means the upgrade waits until a clean backup exists.
2. **Start the new release.** It first runs the migration, a database schema change that can't be undone, and then starts the server.
3. **Check the result.** Start a test session and ask the agent to run a command.

The order matters because a rollback might require restoring that backup. A patch release, where only the third version number changes, has no migration and can skip the backup.